`baa_content_hash` and `baa_version_label` are optional fields on the Compliance API activity `org_hipaa_full_configuration_enabled` (listed by `GET /v1/compliance/activities`). Together they identify the Business Associate Agreement (BAA) that the administrator accepted when enabling the unified HIPAA configuration. `baa_content_hash` is the agreement's SHA-256 digest in hex, and `baa_version_label` is its version label, such as "2026-05-06". Both fields are absent when no agreement was accepted at that step, for example because Anthropic enabled the configuration.